**Q: I've sat through plenty of trainings that left me with nothing but notes. Does the Claude Academy course for scientists leave me with anything I can keep using in my research afterward?**

It does. In AI Fluency for Scientists (beta), you build three things as you go. One is a workspace where Claude already knows your research, so you can stop explaining it. Another is an agent that finds the new papers in your field and reports to you every week. The last is a benchmark made of five tasks, which shows whether a new model is better at your own work.